**Decision guide: should an investment firm move to a newly released model?**

Anthropic's guide "The AI investment firm" gives a rule for this decision: switch to a new model once it matches the current one on evals. Evals are scored tests built from a team's real work. They show when an agent can be trusted with more and which model should run a task, and when a new model comes out, the same evals show whether it is ready to adopt.

**Is the firm ready to test?** Leading firms keep their skills current (a skill is a set of instructions that Claude follows much like an employee would). They also connect Claude to their data providers and internal systems. Both habits let the evals on a new model run smoothly.

**What is the test?** The firm runs the same evals on the new model and compares its work with the current model's.

**What if the scores hold?** The firm upgrades to the new model.

**What if the scores drop?** The firm adjusts the instructions and skills, then tests again. It continues until the new model meets or exceeds its predecessor's performance.

**What carries over after a switch?** The guide names four things that a firm needs in order for Claude to apply its senior people's methods widely: connected data, methods written as skills, evals that score the agent's work, and a memory of past work. The firm owns all of them, and its teams refine them as they work. Each new model begins from everything the firm has built.